**Reading a legal summarization prompt for the Claude API, line by line**

Anthropic's Python example for summarizing sublease agreements splits its wording between two places in a `client.messages.create()` call. The `system` parameter holds one sentence that assigns Claude a role: "You are a legal analyst specializing in real estate law, known for highly accurate and detailed summaries of sublease agreements." Everything else, both the instructions and the agreement, travels in a single `user` message built like this:

```python
details_to_extract_str = "\n".join(details_to_extract)

prompt = f"""Summarize the following sublease agreement. Focus on these key aspects:

{details_to_extract_str}

Provide the summary in bullet points nested within the XML header for each section. For example:

<parties involved>
- Sublessor: [Name]
// Add more details as needed
</parties involved>

If any information is not explicitly stated in the document, note it as "Not specified". Do not preamble.

Sublease agreement text:
{text}
"""
```

**Opening line.** It names the task and introduces the aspects to cover.

**The list.** `details_to_extract` is a Python list of strings such as "Responsibilities (utilities, maintenance, and repairs)". Joining it with a newline puts one item on each line.

**The format sample.** The `<parties involved>` block, with `- Sublessor: [Name]` inside, shows the wanted shape. Since each part of the summary arrives inside its own tags, later code can pull out any section separately, and all summaries share one pattern. You can adapt the tag structure to your own use case.

**The two guard sentences.** The first supplies a fixed phrase, "Not specified", for details that the agreement does not state, so gaps are marked and not filled. The second asks for no introductory text before the summary.

**The document.** The agreement comes last, after the label "Sublease agreement text:".